An engineer at a vehicle leasing company likes tests that pass or fail. For a planned feature in which Claude condenses fleet lease contracts, his only automated check is a word count. A short summary passes, yet the sales lead calls it too thin on pricing while the lawyer calls it careless about termination.

He has run into a known difficulty. Evaluating summary quality is notoriously challenging because, unlike many other natural language processing tasks, it often lacks clear-cut, objective metrics. The process can be highly subjective, and different readers value different aspects of the same summary.

For that reason, success criteria should be established before building legal summarization with Claude. The engineer gets both readers to agree in writing on what a good summary must achieve, drawing on criteria such as factual correctness, legal precision and conciseness, and assesses Claude's output against that agreement.